A cron entry restarts a marina's berth-request responder every so often, purely so that it picks up the identity token its platform keeps rewriting on disk. The developer would like to delete that cron entry.

With Workload Identity Federation (WIF), which trades an identity provider's JWT for a short-lived Claude API token, the Anthropic SDK can be pointed at the file directly:

```bash
export ANTHROPIC_IDENTITY_TOKEN_FILE="/var/run/secrets/anthropic.com/token"
```

On every exchange the SDK rereads this path, so a projected token that rotates on disk is always current.

The other variable, `ANTHROPIC_IDENTITY_TOKEN`, holds the literal JWT as a string, for example `eyJhbGciOiJSUzI1NiIs...`. It is meant for platforms that inject the token as an environment variable instead of a file. One of the two must be set, along with `ANTHROPIC_FEDERATION_RULE_ID` and `ANTHROPIC_ORGANIZATION_ID`, for the direct environment-variable path to activate.